**Why does the restore end the swap with `ANALYZE`?**

*Both databases are renamed in my self-hosted Claude Managed Agents deployment. What does this last command do, and how do I run it?*

`ANALYZE` rebuilds the statistics that PostgreSQL uses to plan queries, and it's the final step of the database swap on both platforms. With Docker Compose, run it from the old Compose directory, leaving the variables for the container to fill in:

```bash
docker compose exec -T postgres sh -c 'psql -U "$POSTGRES_USER" -d "$POSTGRES_DB" -c ANALYZE'
```

With Kubernetes, connect to `<database>`, which is now the restored data, as `<role>` from your connection string, and run:

```sql
ANALYZE;
```

The Kubernetes run may print warnings about system tables, and you can ignore those.